**Worked Example: Comparing Vendor PDFs in Claude Cowork**

Anthropic's Claude Cowork product guide gives this example task for Cowork in its Claude product matrix:

"Read the five vendor PDFs in my Downloads folder, compare them on price and SLAs, and put the result in a spreadsheet."

SLAs are service-level agreements. The parts of the request line up with several capabilities that the guide describes.

**The inputs.** The five PDFs sit in the Downloads folder. Through local file access, Cowork reads files on the user's machine directly and writes to them directly. Nothing has to be uploaded, downloaded or copied into a chat window.

**The workload.** For large tasks, Cowork has sub-agents. They break a large task into pieces and run those pieces in parallel, which streamlines the work.

**The wait.** Cowork supports long-running work, meaning it works on a task for as long as the task takes. The user keeps the app open and comes back to finished work.

**The output.** The request ends with a spreadsheet, which falls under what the guide calls real deliverables. These include Excel files with working formulas, PowerPoint decks and formatted documents that can be handed off without reformatting.

**The follow-up.** If the vendor comparison needs more work, the spreadsheet can be opened and refined further in Claude for Excel. Slides that Cowork produces can be refined in the same way in Claude for PowerPoint.